For QuickBooks users, the content-strategy skill in Anthropic's Small Business plugin has Claude fetch invoice line items through `profit_loss_quickbooks_account`. Claude is told to read either the rows or `monthlyBreakdown` from the response. The skill warns never to read the summary fields, and it gives the reason: the response's `totalExpenses` reports 0 against real rows.